A paralegal named Ngozi relies on a skill for drafting client letters and wants to revise it in the middle of a busy day. She worries that she will have nothing to work with while her company's security check looks at the revision.

That check is skill scanning in Claude Desktop on third-party (3P), which reviews a skill or plugin whenever a user saves a new version. The answer depends on her app version. In Claude Desktop 20.12914.0 or later, the version that she had before stays in use until the new version passes the scan, for skills and for plugins.

Before Claude Desktop 20.12914.0, only plugins keep their earlier version this way. The earlier version of a skill goes out of use as soon as the user saves the new one. On an older build, Ngozi should revise the skill at a time when she can do without it.